A DevOps engineer has spent twenty minutes clicking through the Zoom App Marketplace. He has found every credential for his team's Rivet-based User OAuth app except one signing secret, and no page seems to show it.

Zoom's Marketplace is the wrong place to look for it. The key is `RIVET_STATE_STORE_SECRET`, which the Rivet SDK reference in the partner-built Zoom plugin for Claude describes as the state store signing secret. It differs from the other core keys, whose values come from the Zoom App Marketplace, because the developer generates this one. It is needed only for User OAuth, which is the flow that his team's app uses.

He should generate the secret himself and store it in a secret manager. The reference's example `.env` shows a placeholder that his generated value replaces:

```env
RIVET_STATE_STORE_SECRET="replace-me"
```